**Placeholder rules: the two triggers for a missing activity**

A placeholder stands in for what one data source lacks in the Compliance API's Security posture daily check. Two Look into rows defer to the placeholder rules in place of the normal wait. In row 10, `attestation` is present while your store has no activity for the control, or only ones older than `attested_at`. In row 11, `status` is `failed`, `current_value` is `null`, and the newest stored activity is absent or not `control_failed`. Row 11 also requires acting once when `status` leaves `failed`.